Restructured search APIs, a formal rule in tool calls, and more useful or creative tools are three possible remedies for three different agent problems. The first addresses an agent that misunderstands its task, perhaps for lack of key information. The second is meant to identify and fix a failure that keeps recurring. The third gives an agent that cannot fix its errors another way to approach the problem. Anthropic poses them as questions for developers to ask in "Building agents with the Claude Agent SDK" (September 2025).